**Thinking blocks that appear in the middle of a tool loop**

If your tool loop on Claude Sonnet 5.5 receives thinking blocks after you send back a tool result, and not only at the start, that is expected when adaptive thinking is on. The model can reason ahead of its first tool request, read what the tool returned, and reason once more between calls. You get this behavior from `thinking={"type": "adaptive"}` in the Messages API request, without adding any beta header. Anthropic's name for it is interleaved thinking.